**Q: I'm on Linux. I think I can skip the ops container in the openshell-policy quickstart even with the gateway in Docker. True?**

True, on two conditions. On Linux the host shares the containerized NVIDIA OpenShell gateway's network, so the ops container, which otherwise runs the tools through `scripts/ops`, is optional. First, the OpenShell CLI and the prover must be installed on the host. Second, you set this variable:

```sh
XDG_CONFIG_HOME=$PWD/state/openshell/config
```

It lets the CLI and agentpolicy, the quickstart's own code, find the gateway that `make gateway-up` registered. With both in place, you run the `make` targets as they are, without the `scripts/ops` prefix. This applies to the openshell-policy directory in Anthropic's claude-quickstarts repository.